**Fields for each configuration in a Claude API latency comparison**

Each configuration in a Claude API latency comparison is described by four things: seconds, quality, cost per task, and the number of runs behind the figures. Where a target was given, the description also says whether that configuration meets it. These fields appear for both headline results, the best at no more than today's cost and the best within the cost limit.